A film-festival programmer receives a shortlist from a team of agents and asks why one documentary was dropped. The developer's first idea is to make every helper write notes to a log file.

Claude Managed Agents (beta) already exposes this work through threads, context-isolated event streams that each have their own conversation history. For agents on the roster (`subagents.predefined_agents`), each one works in its own session thread, which the developer can list and stream. For a workflow run, the background execution of an agent-written program that runs many agents, the developer follows progress by its phases and can read each of the run's threads.

If a roster specialist assessed the documentary, its session thread shows what happened. If a run screened all submissions, the relevant run thread does. Both options belong to the `multiagent_20261001` type; Amazon Bedrock offers only `coordinator`, which can't start runs.